Keeping the site director as the person who does the work on a risk assessment, with AI acting as reviewer and coach, was the point that mattered to Regan Marshall, IT Manager at YMCA South Australia. Each Children's Services site there has a handful of risk assessments that must meet legislative criteria and also fit the physical location. Marshall explained that the director "still needs to do all the work; they have just been provided direction." The tool that gives that direction is the organization's custom Claude skill, which responds to a draft with coaching on what to fix.